**New to this. We use Claude Models on Google Cloud (Anthropic managed), and I have `usageAnalytics.list`. Is that enough to pull spend too?**

It isn't. In the Usage and Cost Analytics API (beta), each endpoint has its own IAM permission on Claude Models on Google Cloud (Anthropic managed). `usageAnalytics.list` is what the `/usage` endpoint needs, which gets you token and request counts. Spend comes from the `/cost` endpoint, and that one needs `costAnalytics.list`.

Both endpoints are available on this platform. Call them through the organization-level base URL, and authenticate with Google Cloud credentials instead of an Admin API key.